**Q: When did Spotify start using the Claude Agent SDK, and in what form?**

Spotify integrated the Claude Agent SDK in July 2025, according to Anthropic's customer case study. The SDK, a collection of tools for building agents on top of Claude Code, went into Fleet Management, the framework Spotify introduced in 2022 for applying code changes across dozens, hundreds or thousands of repositories at once. It took the form of a background coding agent that operates autonomously from a natural language prompt to a merged pull request. Spotify's focus was automated background coding rather than interactive development.